**Our VMs get terminated at a time we know in advance. Can a Claude Code self-hosted runner wind down before that? Do I pass it minutes remaining?**

Use `--retire-at <epoch-seconds>`, and pass an absolute Unix timestamp in seconds, not a duration. The flag exists for infrastructure that kills the runner at a known time, so choose a moment that leaves a margin before the kill. The environment variable is `SELF_HOSTED_RUNNER_RETIRE_AT`, and both are unset by default.

Values before 2001 or after the year 5138 are out of range, and the two forms treat them differently: the flag rejects such a value, while the environment variable ignores it. The runner executes Claude Code cloud sessions on your hosts in a self-hosted environment, a public beta on Team and Enterprise plans.